Leadership at a credit union sends its developer a wish list for an annual review of the Claude Enterprise rollout: who is active, how many seats exist, which shared tools caught on, and what was spent. The Claude Enterprise Analytics API offers four kinds of data that line up with the list.

- **User activity:** daily metrics for each user.
- **Activity summaries:** organization-level daily, weekly, and monthly active users, seat counts, and pending invites.
- **Project, skill, and connector usage:** adoption breakdowns that include both classic projects and the new projects experience.
- **Cost and usage reports:** token usage and cost over time.

The spending item depends on the plan. Cost and usage reports apply to usage-based Enterprise plans, and on seat-based plans they reflect usage credits only. Those cost and usage endpoints are legacy, and new integrations use the Usage and Cost Analytics API.